`moved_by_owner` is an optional boolean (or null) on the `claude_artifact_moved` activity, which the Compliance API endpoint `GET /v1/compliance/activities` returns when a Claude artifact is moved into, out of or between folders. A value of `true` means the person who moved the artifact was its owner. A value of `false` means that someone other than the owner made the move.